Most of a medical-transport dispatcher's systems already live on AWS, and its developer wants the Claude-based trip-request parser there as well. The requests include patient details. Before moving, the developer asks whether Anthropic's data handling rules differ from those on `api.anthropic.com`.

Claude Platform on AWS follows the same data retention policy as the first-party Claude API, and Anthropic is the data processor on both. HIPAA readiness, the arrangement for protected health information, applies to the eligible features that Claude Platform on AWS supports, so the developer confirms that each feature is both eligible and supported there. Zero data retention (here Legacy ZDR) is available on request through an Anthropic account representative, though an organization using HIPAA readiness does not also need it. Amazon Bedrock is a different case: there the cloud provider is the data processor.